When an MCP client runs a Bash or PowerShell command through Claude Code's `claude mcp serve`, the result can come back while the command is still going. That happens if the call included `run_in_background: true`, and it can also happen when a foreground command hits its timeout and is moved to the background. On Claude Code v2.1.295 and later, the result's JSON text then tells the client where the command's output file is, in a field called `backgroundOutputPath`.